"Can I just overwrite the existing Secret with the new files?" asks a developer at a used-instrument marketplace, whose pricing tools run on Kubernetes. The team's Claude Enterprise MCP tunnel is Helm-installed with a certificate authority (CA) and key that they supplied, and an Owner has already added the new CA to the tunnel.

The procedure uses a new Secret name. From the directory that holds the `ca.crt` and `ca.key` to deploy, with `tunnel-ca-b` as an example name:

```bash
kubectl -n mcp-tunnel create secret generic tunnel-ca-b \
  --from-file=ca.crt --from-file=ca.key
```

Next, the developer records the name that `certificates.caSecret` currently holds in the Helm values, and then sets that value to `tunnel-ca-b`. The recorded name is what going back needs, and it identifies the Secret to delete at the end. This work happens in each cluster, and an install with another name uses it in place of `mcp-tunnel`.